**I spotted an error inside a server tool's result block. My move?**

*Claude API with `claude-opus-5-6` and web search. Logs show a search error in the response. Habit says I should acknowledge it with an error message so the model can carry on.*

That habit comes from client tools, which your own code runs and whose failures you report through a `tool_result` with `is_error` set to `true`. Server tools work differently, and you send no error result for them. The API has already placed the error in the tool's result block.

In most cases Claude, including `claude-opus-5-6`, then continues with another approach or gives the user an explanation. That describes most cases and not all of them. For the specific codes that a search can return, consult the web search tool's list of errors.